Verification subagents, dedicated agents that test or validate a main agent's work, are effective in four uses according to Anthropic's article "Building multi-agent systems: When and how to use them" (January 23, 2026). Quality assurance covers running test suites, linting code and validating outputs against schemas. Compliance checking covers verifying that documents meet policy requirements and checking outputs against rules. Output validation confirms that generated content meets specifications before delivery. Factual verification has a separate agent verify claims or citations in generated content.